**Building a retry countdown from Claude Code's stream**

A status line such as "attempt 2, next try shortly" can be assembled from the `system/api_retry` event that `claude -p --output-format stream-json` emits before a retry. The count, which begins at 1, comes from `attempt`; the allowance for this particular failure cause comes from `max_retries`; the wait in milliseconds comes from `retry_delay_ms`. The failed attempt's HTTP code is in `error_status`, which is `null` when the API returned no HTTP response. The event is identified by `uuid` and tied to its session by `session_id`.